**We manage our Claude Enterprise MCP tunnel with Argo CD. How do I add a route for our identity provider, and can auto-sync stay on?**

Turn automated sync off while you make the change. The route goes under `gateway.config.routes` in your chart values, the same place used for Helm and `kubectl apply` deployments. Here `docs` is the MCP server and `auth` is the OAuth authorization server:

```yaml
gateway:
  config:
    routes:
      docs: http://docs-mcp.example.corp:8080
      auth: https://sso.example.corp:8443
```

Repeat the change on each cluster that runs the tunnel stack. Be aware that the route opens every path on that host and port to Claude and to any process that can reach the proxy, so prefer an address that serves only the OAuth endpoints when one is available.